**What identity does a self-hosted Claude Managed Agents pod show HashiCorp Vault? I'm creating the Vault role and don't know what to tie it to.**

Bind the role to the server's Kubernetes service account. With `secret_store.type: hashicorp_vault` and the `kubernetes` login method, the server presents its service account token at each login, and it logs in as the role named in `secret_store.kubernetes.role`.

The token comes from the path in `secret_store.kubernetes.service_account_token_file`, which defaults to `/var/run/secrets/kubernetes.io/serviceaccount/token`. Change that setting if the token sits elsewhere.

The server also has to know where Vault mounts the login method. `secret_store.kubernetes.mount_path` defaults to `kubernetes`. The AppRole method has a matching setting, `secret_store.approle.mount_path`, whose default is `approle`. Both are separate from `secret_store.mount`, the path of the KV version 2 secrets engine.